**Input tax credits and individual Anthropic customers in Japan**

Input tax credits for Japanese consumption tax (JCT) are not available to individual customers who use Anthropic services for personal use. These customers are responsible for the tax themselves, which Anthropic levies at 10% effective April 1, 2026. The treatment is the same as for other services in Japan. Corporate customers subject to consumption tax, by contrast, can receive the credits.